# Decision guide: choosing a filter for List API Keys

The List API Keys endpoint of the Claude API (beta, `GET /v1/organizations/api_keys`) offers five filters, each an optional query parameter. The right one depends on the question being asked about the organization's keys.

| Question | Parameter |
|---|---|
| Which keys did a certain person create? | `created_by_user_id` |
| Which keys act as a certain user or service account? | `principal_ids[]` |
| Which keys belong to one Workspace? | `workspace_id` |
| Which keys are in a certain state? | `status` |
| Which keys are of a certain type? | `key_types[]` |

**Creator or principal.** These two filters are easy to confuse. `created_by_user_id` takes the ID of the User who made the key. `principal_ids[]` is an array of strings and matches on the principal, meaning the user or service account that the key acts as. Passing an empty value in `principal_ids[]` selects keys that act as neither a user nor a service account.

**Workspace.** `workspace_id` takes a Workspace ID as a string and filters the list by it.

**Status.** `status` takes one of four values: `"active"`, `"archived"`, `"expired"` or `"inactive"`.

**Type.** `key_types[]` takes an array of `BetaAPIKeyType` values, which are `"legacy_admin"`, `"legacy_workspace"`, `"service_account"` and `"user"`. This filter has a consequence that the others lack: Admin API keys show up in the results only if the request asks for them, so anyone who wants them listed has to use it.